# Access and lifecycle of a Claude smart report

A smart report is an analysis of how a team uses Claude, built from a sample of its transcripts. The feature belongs to Claude Enterprise plans and stays off until an Owner or Primary Owner enables it. Access then comes from a person's role, from delegation, or from sharing.

**Role.** Primary Owners, Owners, Admins, and custom roles with analytics view access can both create and view reports.

**Delegation.** A delegate is someone, such as a team lead or department head, given scoped access without being made an admin. Delegates create and view reports as well, but only for the groups, departments, or cost centers assigned to them.

**Sharing.** A report can be shared with individual users in the organization by clicking "Share" and adding people. The shared report opens only through the sharing link, and that link works for two audiences: the named recipients and admins who can already view reports. Sharing does not have to wait for a finished report. Recipients can be added while the report is being created or is still generating, which is called pre-sharing. They can open the report the moment it is ready, and the admin does not repeat the setup.

**Removal.** Admins can delete any report, and the process has two stages. The first is archiving: in Analytics > Smart reports, the report's three-dot menu offers "Archive." The second begins with turning on "Show archived" at the top of the page. From there, the admin opens the report's three-dot menu again, selects "Delete," and confirms with "Delete report."